**Q: I assumed the Agility CMS connector could only inspect models and containers, never save them. Correct?**

That is mistaken, because the tool list has save tools alongside the get tools. In its Claude marketplace listing, the Agility CMS MCP server's model and container tools include four for inspection: `get_content_models`, `get_content_model_details`, `get_component_models` and `get_component_model_details`. They also include two for saving: `save_component_model` and `save_container`. The listing says the server's tools can inspect or change content models, component models and page templates. Saving still depends on the user's Agility account, since the server inherits its permissions and read-only users stay read-only.